Kwame is writing a one-page guide for colleagues at a logistics firm who will soon start making charts of their figures with Claude. He wants to list, by exact name, the parts they will be using.

For the Zebra BI plugin, the Claude marketplace listing names six skills: `chart-from-data`, `data-source`, `data-story`, `excel-visual`, `story-artifact` and `story-brand`. Kwame adds a few words to each. `chart-from-data` shows figures as a chart or table, `data-source` resolves and remembers a dataset, and `data-story` turns a dataset into a story with one key message. `excel-visual` charts the data selected in Excel, `story-artifact` makes a shareable page, and `story-brand` sets the brand and narrative voice. The six come bundled with the Zebra BI MCP connector.